A support bot that writes a long system prompt to the prompt cache once and then reads it on thousands of later Claude API calls is charged against its growth cap for the write, not for the reads. Each customer's uncached question counts too. The model's output is tallied apart from all of this input. The input rule matches cache-aware ITPM, the input tokens per minute limit that ignores cache reads. The growth cap in question, which can apply to any model, is the ramp limit.